**Q: If I tell Claude when my busy and slow seasons are, the content-strategy skill factors that in, right?**

Yes. In the seasonality step of the content-strategy skill, from Anthropic's Small Business plugin, Claude weights its recommendations against any seasonal patterns you shared. Industry benchmarks fill in for categories without strong user data; the skill's example is "Q1 is strong for tax services". The step also covers timing: Claude flags products that should ramp up or ramp down in the next 30 days based on seasonal patterns. That horizon matches the skill's output, a 30-day brief on what to push, what offers to run and what to hold.